A contractor has just cloned a client's repository and opened Claude Code in it for the first time. She wants an orderly setup before asking for any code changes.

Claude Code has commands for each step of a first session. She runs `/init` to generate a starter `CLAUDE.md` file and then `/memory` to refine it. The exception is a repository that already has an `AGENTS.md` file, where she leaves those two steps out, so she checks for that file first.

Next, she uses `/mcp` to set up any MCP servers that the project needs and runs `/permissions` to set her approval rules. For subagents, which Claude delegates side tasks to, she asks Claude to create the ones that she wants.